**Q: Next sprint adds the advisor tool, task budgets and context editing to our .NET app that calls Claude. Can any of them stay on `client.Messages`?**

None of the three can. In the Claude API C# SDK they are all beta features, called through `client.Beta.Messages.*` with the types in `Anthropic.Models.Beta.Messages`. That namespace defines its own `MessageCreateParams`, so use the one matching the beta client path.

For the advisor tool, the type is `BetaAdvisorTool20260301`. A task budget is a `BetaTokenTaskBudget`, which you assign to the `TaskBudget` property of a `BetaOutputConfig`:

```csharp
new BetaOutputConfig { TaskBudget = new BetaTokenTaskBudget { ... } }
```

Context editing is configured with a `BetaContextManagementConfig` assigned to `ContextManagement`.